An administrator found that the certificate authority (CA) on a Claude Enterprise MCP tunnel had expired and began replacing it. Midway, the team decides that it also wants a different certificate option, which means setting up a second install to take over from the current one. The second install has to wait. The work already underway is a CA replacement, and any CA replacement must be finished ahead of the option change.